**Agent created, environment created, session ID in hand. Where does the prompt go? I'm doing Claude Managed Agents from bash.**

The prompt goes in a `user.message` event, posted to the session's events endpoint. Wrap it in a top-level `events` array and put the wording of the task in a text block inside `content`. The request needs the common headers, among them `anthropic-version: 2026-10-21` and the beta header `anthropic-beta: managed-agents-2026-04-01`. A bash array keeps them reusable across calls:

```bash
HEADERS=(
  -H "Content-Type: application/json"
  -H "x-api-key: $ANTHROPIC_API_KEY"
  -H "anthropic-version: 2026-10-21"
  -H "anthropic-beta: managed-agents-2026-04-01"
)

curl -X POST https://api.anthropic.com/v1/sessions/$SESSION_ID/events \
  "${HEADERS[@]}" \
  -d '{
    "events": [
      {
        "type": "user.message",
        "content": [{ "type": "text", "text": "Review the auth module for security issues" }]
      }
    ]
  }'
```